A tech lead at a small consultancy is about to assign a live Zoom transcription project. Before handing a junior colleague any guidance, she wants to know how current it is and where he should begin reading.

The zoom-rtms skill in the partner-built Zoom Plugin (anthropics/knowledge-work-plugins repository) answers both questions. It covers Zoom Realtime Media Streams (RTMS), which delivers live audio, video, transcript, chat and screen share data to a backend. The skill states that it is based on Zoom RTMS SDK v1.x and official documentation as of 2026, so she can compare that version with the one her team plans to use.

It names two starting points. The SDK Quickstart, at `examples/sdk-quickstart.md`, is the fastest path. The Manual WebSocket guide, at `examples/manual-websocket.md`, is for developers who need full control. If speed matters most, her colleague starts with the SDK Quickstart.